Echoing variables at the top of a launch script, a community radio engineer finds that the one holding the job's credential is blank, so the playlist agent's container has nothing to authenticate with. The setup is a Claude Managed Agents self-hosted environment in which `ant beta:worker poll --on-work` calls a spawn script once per claimed work item. That command does not set `ANTHROPIC_WORK_SECRET` for the script. It delivers the work item as JSON on stdin, and the script extracts the `secret` field itself:

```bash
ANTHROPIC_WORK_SECRET="$(jq -r '.secret // empty')"
export ANTHROPIC_WORK_SECRET
```

These lines belong before the container is started, so that the exported value can be forwarded. The SDK worker inside, `EnvironmentWorker`, uses this per-session credential for its work, including downloading memory stores (the agent's persisted files). The value should reach only that session's sandbox and must never be logged, so the debugging echo has to go.